**What the fact-checker sub-agent verifies in the guided demo**

A fact-checker needs material that it can verify, and the guided demo in Anthropic's `anthropics/agent-sdk-workshop` repository supplies it by connecting its fictional companies to each other. Tinplate Merchant Systems' hiring news mentions the same CPO who is leaving Ironvane Freight Systems. The fact-checker, a specialist sub-agent in this Python demo, gets such real connections to check from the interlinked company data in `mock_data/*.json`.